**Q: I've heard public channels are the best place for Claude Tag requests. Does that mean I should put everything there?**

Not everything. Everyone in a public channel sees the work Claude does there, so two kinds of work go elsewhere. Restricted information belongs in a private channel. Work that only you should see belongs in a DM with Claude.

The preference for public channels applies when more than one place would do, because what Claude learns there helps everyone in the channel. Visibility also covers requests that draw on your personal connectors, the tools from your own Claude account: what Claude posts back in the channel can be read by all of its members.